**Choosing a Claude model by measurement**

To find the Claude model that does your task well enough for the least money, leave price for last. Ask what one wrong answer would cost, and turn that into a minimum share of correct cases. Give all the models identical cases, and eliminate those that score below the minimum. Of the survivors, take whichever has the smallest total run cost per task that it completed. The minimum is called the accuracy floor, and the deciding figure is the cost per completed task.